Connected over SSH to a lab server, a bioinformatics researcher named Noor starts Claude Code and runs `/login`. A browser opens for sign-in, yet the terminal keeps showing "Waiting for authentication…" and never moves on.

This stall usually means that the localhost callback is blocked. It is common over remote SSH, as in Noor's case, and also in devcontainers or behind a strict firewall. Claude Code has a manual login flow for this situation:

1. Copy the URL that Claude Code printed in the terminal.
2. Open it in any browser and complete the login there.
3. Paste the code that is returned back into the terminal.

Since any browser will do, Noor can finish the login on her own laptop and then paste the returned code into the SSH session where Claude Code is waiting.